# Editing a support request about an MCP tunnel

An engineer whose MCP server sits behind a Claude Enterprise MCP tunnel drafted this message to the Anthropic account team:

> Our server gets no `X-Forwarded-*` headers through the tunnel, and the public URL it builds shows an internal hostname. Full logs attached.

A colleague suggested three edits before sending.

**The missing headers are by design.** The tunnel's proxy, which delivers requests to the server, drops `X-Forwarded-*` along with `Forwarded`, `X-Real-IP`, `Cookie`, and similar request headers, and it supplies no forwarding headers itself.

**There is a fix to try first.** The internal hostname comes from `Host`, which holds the host and port of the route's internal URL. Because this server derives its public URL from such headers, the tunnel hostname has to be entered in the server's configuration. On a research preview tunnel, this guidance applies only from release 3.0.0.

**If the fix fails, send a different package.** Logs may include sensitive data, so someone has to review the lines before they are shared. The draft also omits details that the account team needs. A complete request has these parts:

1. The tunnel ID and the tunnel domain.
2. The time of the failure.
3. Output from `doctor`, the tunnel client's command that runs checks and shows which one fails.
4. The log lines, after review.

The engineer set the tunnel hostname on the server and kept the revised draft in reserve.